"Can we halt a step and pick it up later with its approvals intact?" asks the developer of a brewery's batch-release system, which uses workflow runs in Claude Managed Agents. One step has a label order waiting for sign-off.

With async tools (beta, header `managed-agents-2026-04-01`), a workflow run's thread mostly behaves like a subagent's thread, but it reacts to stops with a rule of its own. Any stop other than the budget fails the thread. The thread's scripts end and its open calls close, and calls that wait on the developer are not spared. The label order's pending call would be closed along with the rest.

The release system should treat such a stop as a failure of that thread and clear the related items from its sign-off queue.